Logging only the JSON body of a failed Compliance API call leaves out the value to give to support. The body holds an `error` object with `type` and `message`, and the status code is non-2xx, as in the standard Claude API error format. The value to include in an escalation travels separately, in the response header named `request-id`, so a client should record that header along with the body.